**Certificates are back in `data/`: what remains?**

With setup passed or the certificate copied, a Docker Compose MCP tunnel in Claude Enterprise that was rebuilt without a backup still needs both containers created again. The exception is an install where switching to a certificate authority (CA) that setup added has recreated them already. Then consider the connect token you stored. If it is a new one, ask an Owner to revoke its predecessor, the final step of "Rebuild without a backup".